Mystery novelists upload chapters to a manuscript-feedback service built on `claude-fable-5-2`. Now and then that model's safety classifiers decline a request, which returns HTTP 200 with `stop_reason: "refusal"`. The developer has a retry loop that resends the chapter to another model, and he would like to delete it.

The Claude API's refusal fallbacks rerun a declined request on a fallback model inside the same call. This is a beta feature, and over raw HTTP any beta feature is requested by naming its beta ID in the `anthropic-beta` header, on top of `Content-Type`, `x-api-key` and `anthropic-version`:

```bash
curl https://api.anthropic.com/v1/messages \
  -H "Content-Type: application/json" \
  -H "x-api-key: $ANTHROPIC_API_KEY" \
  -H "anthropic-version: 2026-10-21" \
  -H "anthropic-beta: server-side-fallback-2026-07-01" \
  -d '{
    "model": "claude-fable-5-2",
    "max_tokens": 16000,
    "fallbacks": [{"model": "claude-opus-4-8"}],
    "messages": [{"role": "user", "content": "Critique the pacing of this chapter: ..."}]
  }'
```

The fallback model can itself refuse. The Batches API rejects `fallbacks`, the parameter is unavailable on Amazon Bedrock, Vertex AI and Microsoft Foundry, and it is not listed for Claude Platform on AWS.